If one sub-agent composed a quote instead of copying it, other sub-agents in the same run may have done likewise. For that reason a single mismatched quote gets its whole column flagged for a wider spot-check, while the cell itself is downgraded to `needs_review` with the note `quote_mismatch`. Mismatches are found by re-reading the document at the cited `location` and comparing character-for-character. This check belongs to the Step 4 normalization pass of the tabular-review skill in Anthropic's corporate-legal plugin (claude-for-legal repository).